**We ran the Claude Tag on-call setup, and it attached a Bundle. How do I edit that Bundle's allowed hosts through the API?**

That Bundle has to be edited in claude.ai. Certain Claude Tag Bundles can't be changed through the Claude Tag API, and the one that an on-call setup attaches is among them. It is one example from that group, so other Bundles can carry the same restriction.

Allowed and blocked hosts are stored as domain entries, the rules in a Bundle that let Claude's network requests through or refuse them. For the on-call Bundle, plan to make those changes in claude.ai and leave it out of any automation that writes to Bundles. The Claude Tag API is in beta and available only to Claude Enterprise organizations.